**I'm fairly new and keep hearing about "prompt caching" for Claude. When did it first appear, and what was it supposed to improve?**

Prompt caching arrived in the Claude API on August 14, 2024, as a beta feature. The idea was to cache prompts and reuse them, and it targeted two things: speed and price. Anthropic stated that it could reduce latency by up to 80 percent and costs by up to 90 percent.

Read both figures as ceilings, since each was given as "up to." Also keep them matched correctly: 80 percent referred to latency and 90 percent to cost. The beta phase ended on December 17, 2024, when prompt caching became available in the Claude API without a beta header.